# How to diagnose a Claude apps gateway that won't start on AWS

Claude apps gateway, the sign-in and model-forwarding service for Claude Code, can run on Amazon ECS with secrets in AWS Secrets Manager, its image in Amazon ECR, and its store in Amazon RDS for PostgreSQL. Find how far startup got, then apply the matching step.

**1. If the gateway logged nothing, read the ECS stop reason.** `ResourceInitializationError` means either that the execution role can't read the secrets or that the private subnets can't reach Secrets Manager or ECR.

**2. Fix the permission.** Give the execution role `secretsmanager:GetSecretValue` on the ARNs of the three `gateway-` secrets.

**3. Fix the network path.** Route egress through a NAT gateway. With no NAT gateway, create interface endpoints for Secrets Manager, ECR, and CloudWatch Logs, and add an S3 gateway endpoint. The CloudWatch Logs endpoint belongs on the list because the `awslogs` driver needs it at the same stage.

**4. If boot exits with a Postgres connection timeout, check reachability.** The database security group may not admit the gateway's security group on port 5432, or the service may run outside the database's VPC. Add a rule on the database's group allowing 5432 from the gateway's group, and place the service in the same VPC as the DB subnet group.

**5. If boot exits with a Postgres TLS certificate verification error, check the image.** The connection string sets `sslmode=verify-full`, yet the image doesn't trust the RDS CA bundle. Either the bundle was never copied in or `NODE_EXTRA_CA_CERTS` doesn't point at it. Add two Dockerfile lines, one copying the bundle and one setting `NODE_EXTRA_CA_CERTS`, then rebuild, push under a new tag, and redeploy.